**Q: I'd like a second agent to check the analyst's numbers in the assistant-ui Managed Agents quickstart. If I add the multiagent config, will the handoff just show up in the chat?**

Not without more work. The assistant-ui × Claude Managed Agents quickstart (in anthropics/claude-quickstarts) suggests this extension as a multiagent red-team pass. You add a roster so the analyst hands its numbers to a reviewer that has no tools:

```
multiagent: { type: "coordinator", agents: [...] }
```

The handoff events, `session.thread_created` and `agent.thread_message_sent/received`, already arrive on the session's event stream. However, the reducer in `lib/managed-agents/reducer.ts`, which turns events into chat messages, currently ignores them. To display the handoff, the extension also needs a rendering branch for those events.